The `workspace:developer` scope opens every non-administrative Claude API endpoint in one workspace, the workspace of the Workload Identity Federation rule that carries it as `oauth_scope`. A token minted under such a rule can call:

- Messages, including streaming and token counting
- Models
- Managed Agents and their sessions
- Files
- Skills

A workspace API key in the same workspace has matching access.